**Q: Where does the policy manual go in the cost cookbook's starting agent? Retrieval? A tool?**

The unoptimized version uses neither and places the manual inline. In the Claude Cookbook's Cost Optimization example for the Claude API, the full manual sits inside the system prompt, after the role and instructions, wrapped in two delimiter lines. The Python looks like this, with the instructions shortened:

```python
SYSTEM_PROMPT = (
    "You are a Senior Adjuster in Acme Insurance's auto claims unit; ...\n\n"
    "=== UNDERWRITING MANUAL ===\n"
    f"{POLICY_MANUAL}\n"
    "=== END MANUAL ==="
)
```

`POLICY_MANUAL` is a string holding the whole manual, about 12K tokens. The `=== UNDERWRITING MANUAL ===` and `=== END MANUAL ===` lines mark where it starts and stops. This layout is the agent's starting point before any cost levers are applied, and it brings the system prompt to 30,395 characters.